No setting is needed to get source references from the web search tool on the Claude Messages API, because citations are always on. They appear in the `citations` array of the answer's `text` blocks. The excerpt in `cited_text` is capped at 150 characters, while `url` and `title` say which source it came from. In a conversation with further turns, the `encrypted_index` reference has to be sent back as well. An object with these four fields has the type `web_search_result_location`.